# Before and after: repairing a batch whose requests share too little to cache

A developer batches tasks about one long annual report through the Message Batches API with the Python SDK. After submitting, she notices two flaws in how the requests were built.

**Before.** Each request's `system` text began with its own task wording, followed by the report, and only the first request had a `cache_control` block. Prompt caching works in batches, and its discount can stack with the batch discount, but hits are best-effort because requests run asynchronously and concurrently. This layout lowered the odds further.

**Stopping the flawed batch.** Since it was still processing, she canceled it with `client.messages.batches.cancel(MESSAGE_BATCH_ID)`. The batch eventually reached `ended`, and she checked it for partial results from requests processed before the cancellation, to avoid repeating that work.

**After.** All requests use one identical `system` list, the report carries the cache marker, and the task wording moves to the user message.

```python
import anthropic
from anthropic.types.message_create_params import MessageCreateParamsNonStreaming
from anthropic.types.messages.batch_create_params import Request

client = anthropic.Anthropic()

def build(custom_id, task):
    return Request(
        custom_id=custom_id,
        params=MessageCreateParamsNonStreaming(
            model="claude-opus-5-6",
            max_tokens=1024,
            system=[
                {"type": "text", "text": "You analyze annual reports.\n"},
                {
                    "type": "text",
                    "text": "<the entire annual report>",
                    "cache_control": {"type": "ephemeral"},
                },
            ],
            messages=[{"role": "user", "content": task}],
        ),
    )

message_batch = client.messages.batches.create(
    requests=[
        build("risks", "List the main risks described."),
        build("summary", "Write a one-page summary."),
    ]
)
```

The rewrite covers two of the three ways to improve hit likelihood: matching `cache_control` blocks on every request, and as much shared cached content as possible. The third concerns timing. Cache entries have a 5-minute lifetime, so she keeps requests flowing steadily to stop them from expiring.